SDK message passing is a state synchronization pattern for Zoom Apps Collaborate mode that needs no server, as described in the Zoom plugin's Collaborate mode guide. All participants call `await zoomSdk.connect()`, and an `onConnect` listener signals that the app is connected to other instances. State then travels to all connected instances by direct peer messaging with `zoomSdk.postMessage()`.

```javascript
await zoomSdk.connect();

zoomSdk.addEventListener('onConnect', () => {
  console.log('Connected to other instances');
});

async function broadcastState(state) {
  await zoomSdk.postMessage({
    payload: JSON.stringify({ type: 'state-sync', data: state })
  });
}
```